Putting on a hands-on digital-skills class for older adults involves planning the class, finding money for it, running it and measuring how it went. A plugin in the Claude marketplace is described by its listing as handling those four jobs. It comes from Lex of SigmaStudioz, and it is listed under the name Senior Digital Skills Class.